**Q: Nobody reads our Claude usage wiki. Can I get our norms in front of people while they're actually working, without adding hoops to jump through?**

Yes, with organization instructions. This Claude Enterprise admin feature places standing guidance into every Claude conversation across your organization. It works like a system prompt (background instructions Claude receives for a conversation) that carries your team's norms, best practices and guardrails.

The advantage over a wiki is timing and location. The guidance takes effect inside the product at the moment someone is using it, so nobody has to go looking for a document first. That makes it a high-leverage way to shift behavior without adding friction for users.